**Q: Enterprise Admin Console shows Server-side Auto mode checks as off for Claude Desktop. How can I tell whether "off" is actually saved?**

Look for the **Reset to default** label. The switch, which controls whether the model provider behind your LLM gateway reviews Auto mode's actions, is in **Organization settings** on the **Connection** page under **Desktop 3P**. When it's off and its row shows **Reset to default**, the console already stores the setting as off. When it shows off without that label, turn it on and then off, and click **Save changes**, which any change to the switch needs.

The console can't limit the setting to a group, and it takes effect once each user quits and reopens Claude Desktop. Keep it off only until the gateway meets the requirements; Claude Code's built-in safety check ends February 16, 2027.